**Q: I keep losing action items that are buried in threads and invites. Can Anthropic's productivity plugin dig through those for me at the start of the day?**

The command for that is `/update --comprehensive`. In the productivity plugin from Anthropic's knowledge-work-plugins repository, it deep scans email, calendar and chat, flags missed todos and suggests new memories. The README presents it as a morning sync with this example:

```
You: /update --comprehensive

Claude: [Scans email, calendar, and chat for new action items]
        [Flags: "Budget proposal review is due tomorrow — still open"]
        [Suggests: "New person mentioned in 3 threads: Jamie Park,
         Design Lead — add to memory?"]
        [Updates stale tasks and fills memory gaps]
```

Here Claude points out an open task due the next day and asks whether to remember a newly mentioned person. The README adds that without connected communication and project management tools, tasks and memory are managed manually.